**Questions a latency write-up answers, in sequence**

How fast is the Claude API workload now, according to logs, or is it "not measured yet"? What were the results? Under which assumptions: scope, wait and percentile, quality bar, cost limit, platform, and the baseline's place and time? Where does the time go? Which options were tried, and how did each fare? What remains, and what comes next? Those questions, in that order, correspond to the sections of the latency optimization report skeleton.